Tool inputs in the Claude API can stream in two ways: standard buffered streaming or fine-grained streaming. The choice is made tool by tool, and only for tools that you define yourself; Anthropic-provided tools such as web search, Bash, or the memory tool don't offer it. The controlling property on the tool definition is `eager_input_streaming`. Set it to `true` for fine-grained tool streaming, or keep a tool on buffered delivery with the opposite value:

```json
"eager_input_streaming": false
```